**Every effort level on the top row missed the floor**

That result ends an eval-driven hunt for a cheaper Claude configuration. It shows that the eval lies at or above the capability frontier of the models, so moving to a newer model is a question of quality and savings are no longer the subject. The team reports this finding and stops probing for lower cost. The outcome surfaces early because the staircase walk through model tiers and effort levels starts on the top row, and for that reason the entry doubles as the regime test.